To remove Claude Cowork for everyone in a Team or Enterprise organization, log in as an Owner or Primary Owner, open Organization settings > Cowork at claude.ai/admin-settings/cowork, and switch off **Enable for your organization**, found under **Cowork**. An owner who only wants to decide whether sessions run in the cloud should look to a different control, because this toggle sets Cowork's overall availability.